**Flashcards: which tool takes which setting?**

These cards cover the `web_search` and `web_fetch` entries in the `configs` list of the Claude Managed Agents toolset `agent_toolset_20260401` (beta header `managed-agents-2026-04-01`).

**Card 1.** *Beyond `enabled` and `permission_policy`, what can a web tool entry set?*
There are four settings. The domain lists `allowed_domains` and `blocked_domains` apply to either tool, `max_content_tokens` applies to `web_fetch` alone, and `user_location` applies to `web_search` alone.

**Card 2.** *Long pages are filling the agent's context. Which setting helps?*
Put `max_content_tokens` on the `web_fetch` entry. It caps how much fetched page content enters the context and must be a positive integer, as in this Python SDK entry:

```python
{"name": "web_fetch", "max_content_tokens": 50_000}
```

**Card 3.** *Is `example.com/blog` a valid list entry?*
It is valid for `web_search` and invalid for `web_fetch`, which accepts no path on a domain.

**Card 4.** *Which characters are banned from a `web_search` path suffix?*
The path cannot include spaces, `?`, `#`, `$`, `,`, `|`, `^` or `!`.

**Card 5.** *Why choose a plain hostname for search even though paths are accepted?*
The search provider treats a path suffix as a URL pattern, which is not the same as a strict host rule.

**Card 6.** *The entry in card 2 has no domain list. Should it send `[]`?*
It should not. The API rejects an empty list as ambiguous with a 400 `invalid_request_error`. Omitting the field or sending `null` applies no restriction.

**Card 7.** *Can a list hold 70 domains?*
It cannot, because the range is 1 to 64 unique domains, each between 1 and 255 characters.